A DevOps engineer wrote a small automation that rewrites Claude's shell commands just before they run, adding her team's standard flags. Since then, Claude Code sometimes refuses those commands, even though the originals are harmless.

Her automation is a hook, and the session runs in auto mode with server-side classifier review, where the server checks actions before they run. If a hook or a mod changes an action's input after the server's review, Claude Code can deny the action with no verdict.

She can recognize this case by the wording. In interactive terminal and VS Code sessions on a direct connection to the Anthropic API, the denial's text includes:

```
a hook changed this call's input after auto mode reviewed it
```

When that line appears, the cause is the change made after review, so her hook is the place to look.